**Troubleshooting Claude Code by environment**

Four common Claude Code problems trace back to the machine or terminal it runs in.

**Alpine or another musl system: search returns nothing.** Claude Code ships with its own copy of ripgrep, which is why you do not usually install it. That bundled binary can fail on Alpine/musl, and the symptom is that Claude can't find files. Run `apk add ripgrep` to get a system copy, then set `USE_BUILTIN_RIPGREP=0` so that Claude switches to it.

**SSH or tmux: copy/paste and scrolling are broken.** The terminal UI captures mouse events. Holding Shift while you select text bypasses the capture, and configuring tmux to pass mouse events through is the other fix. Two commands avoid the issue entirely: `/copy` puts the last response on your clipboard, and `/export` writes the whole conversation to a file.

**WSL: everything feels slow.** Check the path of the repository. Reading Windows files through `/mnt/c/` carries a known penalty. Relocate the repo into the WSL filesystem, under `~/` rather than `/mnt/c/...`, and the difference in speed is dramatic.

**Mac: a screenshot won't paste.** The usual shortcut is the wrong one here. Cmd+V pastes text, while Ctrl+V takes an image from the clipboard. Dragging the image into the terminal also works.

| Environment | Fix |
|---|---|
| Alpine/musl | `apk add ripgrep`, `USE_BUILTIN_RIPGREP=0` |
| SSH, tmux | Shift-select, tmux mouse passthrough, `/copy`, `/export` |
| WSL | Move the repo to `~/` |
| Mac image paste | Ctrl+V |